If a day is too long for a Claude apps gateway policy change to wait on users restarting Claude Desktop, the 24-hour default before the restart dialog can be reduced, down to `0` for a dialog the moment the app detects the change. Members must be on Claude Desktop 1.40609.0 or later, and the gateway server must run Claude Code v2.1.260 or later. The key to add to the policy's `desktop` block in `gateway.yaml` is `relaunchEnforcementHours`.